A trainer preparing new help-desk staff wants sample first replies for two everyday cases: something is broken, or someone needs instructions.

The ticket-triage skill in Anthropic's customer-support plugin includes initial auto-response templates by category, which Claude uses as a starting point for its suggested first response. The Bug template acknowledges the specific impact, states the logged priority, gives a workaround if one exists and promises an update within the SLA timeframe, the response window for that priority:

```
Thank you for reporting this. I can see how [specific impact]
would be disruptive for your work.

I've logged this as a [priority] issue and our team is
investigating. [If workaround exists: "In the meantime, you
can [workaround]."]

I'll update you within [SLA timeframe] with what we find.
```

The How-to template gives a direct answer or documentation link, adds steps if the question is more complex, and invites follow-up questions.